Last month an infrastructure engineer at a ticket-resale marketplace trimmed the AWS permissions of the company's agent server. Today a colleague can't save a seat-matching agent that names a Claude model released after the server version, and the error reads `model is not supported`.

The permission change is worth examining. A self-hosted Claude Managed Agents server with `inference.provider` set to `bedrock` finds a newer model in the Amazon Bedrock model list, and saving an agent fails with that message when the model hasn't been found. If the server can't read the list, two things need checking: the list permissions, and the `inference.list_models` setting. Restart the servers after changing a setting.

Should the team prefer to go without the list, adding a model entry lets the server use the model. The same error can also mean that Bedrock lists the model under another ID.